ZDR (zero data retention) is enabled by Anthropic one organization at a time. When you create a new organization under an account that already has ZDR elsewhere, the new organization does not receive it automatically. Your Anthropic account team has to enable it separately for each one. This matters for Claude Code, whose ZDR coverage depends on the organization behind the API keys or the Claude Enterprise organization in use.